Two situations on the **Data and privacy** page in Claude's organization settings call for help from Anthropic when a Claude Enterprise organization wants the unified HIPAA configuration for Claude Code. In one, the page has no checked **Unified HIPAA configuration** row, no HIPAA row with an **Apply** button, and no other recognizable control, so the account team or Anthropic Support has to confirm the status. In the other, the unified configuration isn't applied and the visible button won't apply it. That button's whole label is **Apply HIPAA configuration**; the next step is the account team, or Anthropic Support for organizations without one.